**Rust SDK: `spendLimits()` or `spend_limits()` for Claude Enterprise member limits? And what about Java and PHP?**

Rust uses snake case, while Java and PHP use camel case. The Spend Limits API for Claude Enterprise is reached like this:

- Rust: `client.beta().organization().spend_limits()`
- Java: `client.beta().organization().spendLimits()`
- PHP: `$client->beta->organization->spendLimits`

Java and Rust chain method calls and differ only in how the last name is spelled. PHP has no parentheses and uses arrows between `beta`, `organization` and `spendLimits`. In all three SDKs the path runs through the beta organization namespace, and the SDK sends the `anthropic-version` header for you. Authenticate with an Enterprise Admin API key, and remember that Claude Console organizations cannot use this API.